**Q: My pipeline creates Workload Identity Federation rules named after Git branches, like `feature/Login_Fix`. Do I need to clean those up for Claude Platform?**

Yes. The `name` of a rule must match this pattern and be 1 to 255 characters long:

```text
^[a-z0-9-]+$
```

Only lowercase letters, digits and hyphens fit. `feature/Login_Fix` breaks the pattern three ways: the slash, the uppercase `L` and `F`, and the underscore. Spaces are also disallowed. A cleaned-up version such as `feature-login-fix` passes. Have the pipeline lowercase the branch name, replace other characters with hyphens, and check the length. Anthropic applies the same constraint to issuer names and service account names.